**Entry ID Fallback Pattern (Zoom plugin, Virtual Agent)**

The Entry ID Fallback Pattern is the secondary option in the Virtual Agent web example of the partner-built Zoom plugin, found in anthropics/knowledge-work-plugins on GitHub. Its rule is narrow: "Use entry ID only when your flow requires pre-chat data collection that cannot be handled in campaign configuration." The pattern that the same example recommends is the Campaign-First Pattern.